A technical writer wants Claude to read her company's GitHub repositories but never change anything, and she has no wish to register a GitHub App.

Adding GitHub's remote MCP (Model Context Protocol) server as a custom connector with one request header does this. In Claude's **Add custom connector** dialog, she enters the base URL `https://api.githubcopilot.com/mcp/`, adds a request header, chooses **Custom header**, and fills in:

```
Name:  X-MCP-Readonly
Value: true
```

GitHub's server then limits the connector to its read-only tools for everyone who uses it. A URL ending in `/readonly` would instead require a GitHub App with a client ID and secret.

If a GitHub connector is already added, each person can stop Claude from using write tools by setting them to **Blocked** under **Tool permissions** on the connector's page.